**`CLAUDE_CODE_DISABLE_NONESSENTIAL_TRAFFIC` and cloud sessions in VS Code**

While the `CLAUDE_CODE_DISABLE_NONESSENTIAL_TRAFFIC` variable is set, Claude Code in VS Code does not make cloud sessions available. It shows this message:

```text
Cloud sessions are unavailable while CLAUDE_CODE_DISABLE_NONESSENTIAL_TRAFFIC is set
```

The way around it is to open your cloud sessions at [claude.ai/code](https://claude.ai/code) instead of opening them from VS Code.